Anthropic's published copy of the CloudFormation template for a customer-held Amazon S3 bucket, used with Enterprise Frontier Safeguards (EFS) on Claude Platform, is a review copy. It prints the full policy of each of the seven IAM roles so that a reader can see what every role may do. It is not meant for deployment, and it carries the placeholder `o-xxxxxxxxxx` where Anthropic's AWS organization ID belongs. The only file a customer runs is the one from the **Connect storage** dialog box.